Nobody on a yoga teacher-training startup's two-person team wants to maintain code that collects tokens and re-sends blocks each time a long curriculum from Claude pauses. They would like to make one call and receive one curriculum.

The Anthropic SDK can do the resuming for them. Resumable Messages, a beta feature of the Claude API, continue a paused assistant turn with a resumption token. Passing an auto-resume helper at client creation, together with a limit on the resuming requests of each turn, moves that work into the SDK. In Python the helper is `BetaAutoResumeMiddleware`:

```python
from anthropic import Anthropic, BetaAutoResumeMiddleware

client = Anthropic(middleware=[BetaAutoResumeMiddleware(max_resumes=3)])
```

Calls through `client.beta.messages` then return the output of all the requests as a single response. That single response can stand for several requests, and the API bills each of them. It can also be unfinished if the limit is reached or no token is issued.